Because the scan job's IAM role cannot accept model offers on Amazon Bedrock, an AWS admin has to do it before the first scan. The admin submits Anthropic's use case form and accepts the offer for each model by running `aws bedrock create-foundation-model-agreement`. Fable has an extra earlier step: setting the data retention mode named in AWS's model card. This is the first step in running the Claude Security GitHub Action, Anthropic's vulnerability scanner for CI, on Bedrock.